Upgrading from research preview and contacting the Anthropic account team are the two routes left when the Claude Enterprise steps for fixing a wrong MCP tunnel domain or ID don't apply. That happens when a research preview tunnel runs a release earlier than 3.0.0. To tell whether a tunnel is in that group, look at its page in claude.ai for any of three signs: no **Connect tokens** section, a **Beta token**, or a **Beta** badge.